**`inspection-to-capa` without the quality document library**

The `inspection-to-capa` skill in Anthropic's Claude for Manufacturing plugin defines what happens when the quality document library is not available. At step 3, the search of history for the same problem, Claude is told to report "no searchable history available." The skill rules out staying silent, because silence reads as "no recurrence."